The current setup of a parcel-tracking chatbot on the Claude API has just finished its baseline run, and the developer's early cost guess for the speed study now needs firming up. In a measured latency search, the baseline is priced from its measured cost per request. Each other configuration (a combination of model, effort and thinking) is priced from a check that the API accepts it: about twenty requests spread over the task types. Those requests are read for three things only, namely acceptance, tokens and seconds, so they give no verdict on quality. The developer then states which limit binds the plan, dollars or minutes. As stages complete, the plan is re-priced from what each one actually cost.